An engineer at a game studio keeps Claude's per-channel Slack instructions in a Git repository. To let teammates run the sync script easily, she plans to paste the secret into the Python file and post it in a chat thread.

Both shortcuts are wrong for this credential. The script uses the Claude Tag API, a Claude Enterprise beta that configures Claude Tag (Claude answering mentions in Slack), with an Enterprise Admin API key. That key belongs to the organization and stays usable after the person who created it leaves, so a committed or forwarded copy does not expire with that person's departure. It should never be shared or checked into source control. The configuration can live in Git, while the key is read from the `ANTHROPIC_API_KEY` environment variable, as in this Python SDK code:

```python
client = anthropic.Anthropic()

workspaces = client.beta.organization.claude_tag.slack_workspaces.list()

for workspace in workspaces:
    print(f"{workspace.id}: {workspace.slack.workspace_id}")
```